**Trimming my Claude Managed Agents config. If workflows are on by default, the `workflows` line is dead weight and I should delete it, right?**

Keep it. You are correct about the behavior: on the `multiagent_20261001` type, creating an agent without a `workflows` member leaves dynamic workflows enabled. The recommended configuration still spells the setting out:

```json
{"multiagent": {"type": "multiagent_20261001", "workflows": {"type": "enabled"}}}
```

Dynamic workflows let the agent write a program that runs many agents in phases, and every agent in such a run uses tokens, so pair the setting with a session budget. The default also means that deleting the line never turns workflows off; that takes `workflows: {"type": "disabled"}`. The type needs the `managed-agents-2026-04-01` beta header and is not available on Amazon Bedrock.